Joining or starting a meeting or webinar is the third step, not the first, in a React Native app using the Zoom Meeting SDK. SDK initialization and event handler registration come first, followed by authentication of the SDK session or token. The join or start call uses credentials suited to the participant's role, and only afterward does the app handle in-meeting events and network and media state updates. The Zoom plugin for Claude gives this sequence in its Meeting SDK React Native 5-Minute Preflight Runbook.